Enforcing access controls, keeping audit trails and tracing an action back to a particular AI agent all require that the agent have a verifiable identity. When agents have no distinct identities, an attribution gap opens, and Least Agency (giving each agent only the access its specific function requires) cannot be enforced. This is why Anthropic's guide "Zero Trust for AI Agents" says that every other security capability is founded on identity and authentication.